**"Incomplete" means it failed and rolled back, right? I got `workspace_created_incomplete` and was about to resend.**

Don't resend. When an Admin API Create Workspace request that attaches an Enterprise Frontier Safeguards (EFS, in beta) customer-owned bucket returns `workspace_created_incomplete`, the workspace already exists. The request must not be sent again.

This sets the code apart from errors such as `approval_required`, `transcripts_storage_required` or `grant_required`, where the workspace isn't created at all. It also differs from `authorization_check_unavailable`, where the instruction is to wait the seconds given in `Retry-After` and then send the request again. For `workspace_created_incomplete`, go to the Troubleshooting part of the "Manage customer-owned storage" documentation page.